**Our CI pipeline runs `claude ultrareview 1234` on a fresh checkout and fails with `Error: Workspace not trusted`. Nobody is there to type "y", so how do we get past it?**

Add the `--trust-workspace` flag to the end of the command:

```bash
claude ultrareview 1234 --trust-workspace
```

The flag trusts the current folder without asking, and only for that one run of ultrareview, Claude Code's research-preview cloud code review. It requires Claude Code v2.1.309 or later. Because it takes no value, the PR number or base branch goes before it.

Be selective about where you use it. In a trusted folder, git and Claude Code can run programs named in the folder's git configuration and project settings, so the flag belongs only on checkouts whose code you trust.